**Q: User clicks "No" in my app. How do I stop the tool, and does Claude find out why?**

Return a deny result from your Claude Agent SDK permission callback (`canUseTool` in TypeScript, `can_use_tool` in Python) and include a message explaining the refusal. The tool is blocked. Claude sees the message and may try a different approach, so write it as a reason Claude can act on.

```python
async def can_use_tool(tool_name, input_data, context):
    approved = await ask_user(f"Allow {tool_name}?")

    if not approved:
        return PermissionResultDeny(message="User rejected this action")
    return PermissionResultAllow(updated_input=input_data)
```

Here `ask_user` stands in for your own prompt UI. In TypeScript, the equivalent rejection is `return { behavior: "deny", message: "User rejected this action" };`.